# Forum thread: "Can my connector get the Continue with Claude button?"

**Question.** My remote connector has a Community listing. When people add it, Claude first shows a dropdown for choosing a data region. I want new users to sign up with Claude while they add the connector. Do I also have to build this separately for directory installs and chat suggestions?

**Accepted answer.** Keep in mind that signing in with Claude is in beta, so details can change. You have two definite blockers and two more things to verify.

*Blocker one is the listing type.* Community listings don't qualify. You need a Verified listing for the connector, and it must be published and have one server address.

*Blocker two is the region dropdown.* Claude can't show any form before the connector connects. A region picker rules the connector out, and so does a field for a server URL.

*Check your authentication setting.* Being a remote connector is necessary but not sufficient. The listing's **Authentication requirement** has to read **Always required**.

*Check your roles.* You need the Admin role in a Claude Console organization. For testing and review, a Console Admin must also manage the listing on claude.ai using the same Claude account. If one colleague handles the listing and a different one is the Console Admin, fix that early.

On your last question: no. The dialog box that offers **Continue with Claude** appears when someone adds the connector from the Connectors Directory or from a chat suggestion. The request that Claude sends to your authorization server is the same from every place that displays that dialog box, so you write the handling once.